A wait of a few minutes after accepting the zero data retention (ZDR) terms is possible while Anthropic approves your AWS account for Amazon Bedrock, and a wait beyond an hour is a reason to reach your Anthropic account team. The approval covers only the AWS account, not the customers you serve. You still check which of them are eligible, mark those who are, and remove everyone else's traffic from the account. With approval granted and that work finished, you can opt the account in.